**Skipping the first click on a company connector**

Priya runs IT for a logistics firm, and her onboarding checklist includes a step everyone forgets: open Claude Desktop, find the warehouse data server, click to sign in. She wants new hires connected without that step.

Claude Desktop 20.10192.0 or later can sign a user in to a managed MCP server (a remote server that an administrator adds for the organization) without a click. The server's **OAuth** setting must be **Bring your own client**, meaning Priya registers the OAuth client herself. She then turns on one of two switches in the server's OAuth settings, `oauth.autoConnect` or `oauth.enterpriseManaged`.

Version matters across her fleet. Claude Desktop releases before 20.10192.0 ignore both keys, so staff on those older installs keep signing in with a click until they update.